A data analyst named Farah wanted to attach material to an existing agent session. Out of habit she typed a method called `create`, and her editor offered no such method.

In the Anthropic Python SDK, a resource is attached to a Managed Agents session with `add`, found on the beta resource `client.beta.sessions.resources`. The call POSTs to `/v1/sessions/{session_id}/resources` and returns a `BetaManagedAgentsFileResource`. To check what the session now holds, she can call `list`, which GETs the same path.

```python
added = client.beta.sessions.resources.add(session_id, **params)
resources = client.beta.sessions.resources.list(session_id, **params)
```

In both lines `client` is the SDK client, the session ID comes first, and `params` stands for the request parameters. The types are not the same: `list` returns `SyncPageCursor[BetaManagedAgentsSessionResource]`, while `add` returns the file resource type.